**Q: Since the Zoom Video SDK UI Toolkit is all frontend components, I figured I could skip a backend and create the session token in the browser. Does that work?**

No, a backend is required. The partner-built Zoom plugin for Claude marks server-side JWT generation as a required step for apps that use the UI Toolkit, Zoom's ready-made video interface. The backend hosts an endpoint that generates session tokens in the form of JWTs (JSON Web Tokens). That endpoint uses the Video SDK Secret, and the plugin's guide warns that this secret must never be exposed, so the tokens are produced on the server and the frontend fetches them. The backend can be written in Node.js, Python or any other language.